email-signup-testing-and-attribution is the skill in the Email List Growth - Automations.app plugin that measures email list growth and runs A/B tests on signups. An A/B test compares two versions to see which performs better. The skill works with confirmed opt-ins, attribution, subscriber quality, cost and downstream outcomes when measuring results.